**Is there a Claude plugin that can build a website popup from my existing site and branding?**

Yes. Popups Design & Copy - Automations.app is a plugin listed in the Claude marketplace for that job. According to its listing, it takes two inputs, a website URL and a brand kit, and turns them into three outputs: a popup design, the popup copy (the text that appears in the popup), and HTML previews that are mobile-ready. You therefore get the look, the wording and an HTML preview from the same plugin, starting from your site's address and your brand kit.